**Q: I'm comparing Claude Opus 5.6, Claude Fable 5.2 and Claude Mythos 5.2. I assumed adaptive thinking was exclusive to the Fable model. Which ones have it?**

All three do. Adaptive thinking, Claude's thinking feature on these models, is always on for each of them:

* Claude Opus 5.6 (`claude-opus-5-6`)
* Claude Fable 5.2 (`claude-fable-5-2`)
* Claude Mythos 5.2 (`claude-mythos-5-2`)

That means adaptive thinking can't be the deciding factor among them. Compare them on what does differ. Claude Opus 5.6 is built for long-running agentic coding and knowledge work, and Claude Fable 5.2 is built for demanding reasoning and long-horizon agentic work. Claude Mythos 5.2 matches Claude Fable 5.2 in capability but is limited to organizations verified through Anthropic's verification programs.